Scanning a crowded pipeline, a venture investor wonders how much she will learn about the young programs far down the list. Under the Research phase of Anthropic's asset-comps skill (anthropics/life-sciences on GitHub), every competitor gets two things regardless of threat level: a detailed mechanism of action, and its development stage and timeline.

Early-stage competitors, which the skill ranks as Level 3–4, get only two additions. One is mechanism differentiation, and the other is a key differentiator if one is notable. The efficacy figures, incidence rates and dosing details listed for Level 1–2 competitors are not on the Level 3–4 list, because the skill focuses depth on threat level, with Level 4 at minimal coverage. The investor can therefore expect how each early drug works, where it stands, and what sets it apart.